Claude Tag, the way teams tag Claude in from Slack, can draw on anything the team writes down as context for its work. Decisions, conventions and postmortems are all examples of written material it can use. Two kinds of knowledge are invisible to it: whatever lives in direct messages (DMs), and whatever was only said aloud.